**The pencil icon on an old chat message**

A home-brewing assistant lets users fix a typo in an earlier message. The app swaps in the corrected text, keeps all later turns, including Claude's thinking blocks, and resends the conversation. With Claude Sonnet 5.6, the Messages API answers with a 400 error that says "bound to a different conversation."

When a thinking block is sent back, the API checks that everything before it is unchanged: the system prompt, the tools, and the earlier messages. The corrected message sits before the later thinking blocks, so the check fails. Claude Sonnet 5.6 rejects such a request by default.

The same request might succeed on Claude Sonnet 5.5, so a clean record on that model doesn't show that the app is safe. Before switching models, the developer should find each place where code edits earlier turns, the system prompt, or the tools.